Reading two sources is how one report ends up carrying two different numbers for the same thing. To prevent this, the claude-for-manufacturing plugin splits authority by kind of question. A sensor reading or inspection measurement is taken from the raw export, which holds it as recorded and is the reason the skill went there. The identity of a part, work order, lot or asset is taken from the joined file, since an unnormalized raw key would quietly bring back drift that `data-consolidate` had fixed. The rule is written in the consolidated dataset contract.